A student following Anthropic's "Ship Your First Managed Agent" workshop wonders what software the agent has for making a document of several pages with charts in it. The workshop's `postmortem-report` skill, the agent's instructions for building a postmortem PDF, lists what is in the sandbox where the agent works. According to the skill, Python is installed with matplotlib and pandas, and pandoc and LaTeX are there too. It also names the matplotlib class that writes multi-page PDFs:

```
matplotlib.backends.backend_pdf.PdfPages
```

No single route is mandatory. The skill's rule for choosing among these tools is speed: "Use whichever you can do fastest." The student may therefore see a report built through matplotlib or through pandoc and LaTeX, and either fits the instructions.